Priya, a platform engineer, already keeps her company's Anthropic organization in Terraform. She wants her configuration to read which skills exist instead of maintaining a hand-typed list.

The Anthropic Terraform provider, installed from the Terraform Registry as `anthropics/anthropic`, has a data source for this called `anthropic_skills`. A data source looks information up and makes it available to the rest of a configuration. This one fetches a list of skills and returns them in `items`, a read-only Attributes List. It accepts two arguments, `max_items` and `source`, and both are optional, so an empty block is enough:

```hcl
data "anthropic_skills" "all" {}

output "skills" {
  value = data.anthropic_skills.all.items
}
```

Because the provider is in public beta, Priya should expect that breaking changes may require updates to her configuration as development continues.